Telling a customer that something is delayed or will not be fixed, turning down a feature request, and replying about a billing issue are all cases covered by one skill in Anthropic's customer-support plugin. The same skill also handles answers to product questions and responses to an escalation or an outage. It is called draft-response, and its description lists these situations as the times to use it.